**I'm curious why Vanta bothered with AI for remediation at all. Couldn't their team just write the fix instructions once and be done with it?**

Writing them by hand was impractical for Vanta's team to maintain at scale. Compliance frameworks involve thousands of controls across multiple cloud providers, according to Vanta's Claude case study, and that complexity ruled out manual authoring. The need was real, though. Iccha Sethi, VP of Engineering at Vanta, put it this way: "Customers had failing tests and didn't know how to fix them, compromising their security and compliance postures." Vanta, whose trust management platform runs tests to verify security controls, therefore decided to go beyond detecting compliance issues. It built an AI remediation system that uses Claude to generate custom fix instructions automatically when a compliance test fails.